Agent Skills carry the status Not eligible under both data handling programs listed for the feature: zero data retention (ZDR) and HIPAA. Skills are packages of instructions, metadata and optional resources that extend Claude. The status applies to these Claude Platform endpoints:

* `/v1/skills`
* `/v1/messages` with `skills`

Anthropic retains Skill data according to its standard data retention policy.